A museum's exhibit-guide agent has been calling the Claude API directly from a self-hosted Claude Managed Agents server. The IT group now wants those calls to pass through its relay, which accepts the same requests as the Claude API and checks a single long-lived token.

A model gateway of this kind needs no provider change. Keep the default `anthropic` provider, set `ANTHROPIC_BASE_URL` to the gateway's address, and put the credential that the gateway expects in `ANTHROPIC_API_KEY` or `ANTHROPIC_AUTH_TOKEN`.

Choosing `ANTHROPIC_AUTH_TOKEN` brings one more task: remove `ANTHROPIC_API_KEY` in the same change. If the old key stays, the server sends that key to the gateway instead of the token. On Docker Compose, the key is in `.env`. On Kubernetes, it is in the `cma-server-upstream` Secret, which has another name when the server values file has `earlierNames: true`.